**What happens to reasoning between response and replay**

Follow one reasoning block from a Claude Opus 5.5 response to the next request. Is it ever left out, or moved relative to its neighbors? Is its text cut short or re-wrapped in storage, a change that draws a 400 of its own? After a 400, does a retry remove the blocks and leave no record of it? Those questions about `thinking` and `redacted_thinking` blocks make up the thinking-handling check for preserved thinking, the Claude API behavior that binds each block to the conversation that produced it.